Which Slack channels can use a Google Cloud identity in Claude Tag depends on the bundle that holds its connection, subject to the limits for channels with guests and for Slack Connect channels. A freshly connected identity may therefore be usable nowhere, because a bundle made in the connect dialog has no places until someone chooses them. The admin sets the bundle just before clicking **Connect identity**, either with **New bundle** (when shown), **Bundle name**, and **Create bundle**, or by selecting an existing one from the **Access bundle** list.